**A short Claude Tag block entry is a broad one**

Every port, every method and every path of `example.com` is matched by this new domain entry, because those are the block defaults for `ports`, `methods` and `path_patterns`:

```json
{
  "match": {"hosts": ["example.com"]},
  "action": {"type": "block"}
}
```

Adding the same `match` with `{"type": "allow"}` yields something narrower. It still covers all paths, but only port `443` and the methods `GET`, `HEAD` and `OPTIONS`. These defaults apply when an entry is added with the Claude Tag API (Enterprise-only beta).